Where does an Agent Skill connect, and is that destination the expected one? An enterprise reviewer answers the first part by searching the Skill for `urllib`, `requests.get`, `fetch`, `curl` and `http`, looking in its instructions as well as its scripts. The second part is answered by taking each external URL the Skill references and verifying that its domain is an expected one. In the review checklist these are the check for external URL fetches or network calls and the confirmation of redirect destinations.